Owen, a startup founder, has chatted with Claude about his business many times. He expects setup of a new legal tool to fill itself in from those chats and is surprised to be asked the basics.

The cold-start-interview skill, which sets up the ai-governance-legal plugin in Anthropic's claude-for-legal repository, builds a fresh professional profile. Its inputs are the user's typed answers and the documents the user explicitly shares. It tells Claude not to read personal Claude history, unrelated conversations or the home-directory CLAUDE.md, and not to fill gaps from ambient context, prior sessions or user memory.

If something relevant appears in the current conversation, such as a company name that Owen mentioned earlier, the skill says to ask before using it. Nothing personal goes into the practice profile unless he types it or approves it.